**I re-ran the Claude Cookbook MongoDB Atlas fraud notebook and hit an AssertionError after the decisions printed. What is it checking?**

After reading decisions back, this Claude Managed Agents notebook runs self-check asserts so that an unexpected result fails loudly. All five lanes (case categories) must be decided, there must be one decision per pending transaction, and at least one `escalated_to_human` audit event must exist. With `AUTO_APPROVE`, the mode where code stands in for the reviewer, the seeded human override on `txn-review-struct` must also appear. In the Python below, `decided_lanes` is the set of lanes that got a decision, `decisions` and `audits` are the run's records, `PENDING` holds the flagged transaction IDs, and `overrides` lists escalations where the human differed from the agent.

```python
assert decided_lanes == {"clean_approve", "clear_reject", "high_value", "ring", "structuring"}
assert len(decisions) == len(PENDING)
assert sum(1 for a in audits if a["event_type"] == "escalated_to_human") >= 1
if AUTO_APPROVE:
    assert overrides
```